One shared constant holds the model name in a warehouse-inventory assistant, and the team is now adding deployments on several clouds. For Claude Sonnet 4.6, a single string covers every platform except one, so a small lookup replaces the constant:

```text
Claude API                                          claude-sonnet-4-6
Microsoft Foundry                                   claude-sonnet-4-6
Claude Platform on AWS                              claude-sonnet-4-6
Claude Models on Google Cloud (Google managed)      claude-sonnet-4-6
Claude Models on Google Cloud (Anthropic managed)   claude-sonnet-4-6
Amazon Bedrock (bedrock-runtime)                    global.anthropic.claude-sonnet-4-6
```

Amazon Bedrock is the exception, with the longer ID `global.anthropic.claude-sonnet-4-6`. The two AWS entries are easy to confuse: Claude Platform on AWS takes the plain `claude-sonnet-4-6`, while Amazon Bedrock (bedrock-runtime) takes the Bedrock-style form. Both Google Cloud offerings, whether managed by Google or by Anthropic, use the plain ID. Claude Sonnet 4.6 is a legacy model, and Claude Sonnet 5.6 is the current Sonnet.